On Docker Compose, archiving one session's files from self-hosted Claude Managed Agents takes two values: the project and the session ID. With `$project` and `$session` set, a throwaway container mounts the volume read-only and writes a tar archive:

```bash
docker run --rm --pull never --user 0 --entrypoint tar \
  --mount "type=volume,source=$project-ws-$session,target=/workspace,readonly" \
  "$project-sandbox" -C /workspace -cf - . > "workspace-$session.tar"
```

Both values come from the `/workspace` volume's name, `<project>-ws-<session-id>`. See the names with `docker volume ls --filter label=cma-server.workspace=true`, and check a volume's creation time with `docker volume inspect <name>`.